**Using a model's server-defined fallback configuration**

A Claude beta Messages API request can opt in to retries after a policy decline without naming substitute models, by asking for the default fallback configuration that the server defines for the requested model. Where that model has no fallback support, no other model is tried and a decline remains the final result; an explicit list of models would return a 400 error there. This behavior is selected by giving `fallbacks` the string `"default"`.

```json
{"fallbacks": "default"}
```